With `async_tools` on a Claude Managed Agents (beta) session, slow tool calls no longer hold the agent up. The setting is given at the moment the session is created. While the slow calls are running, the agent carries on with its work and replies to messages. The client has a matching duty, which is to answer each tool call as the event for that call arrives.